**Walkthrough: removing a `kubectl apply` install of a replaced beta MCP tunnel**

Suppose a Claude Enterprise MCP tunnel marked "This is a beta tunnel" was deployed with `kubectl apply` under the default name `mcp-tunnel`. Its replacement, `mcp-tunnel-3`, is live, members have reconnected, and the old connectors are gone. Such installs follow the Helm instructions wherever `kubectl apply` has none of its own.

Scale the old deployment to zero and wait for its gateway pods to be deleted:

```bash
kubectl -n mcp-tunnel scale deployment/mcp-tunnel --replicas=0
kubectl -n mcp-tunnel wait --for=delete pod --timeout=330s \
  -l app.kubernetes.io/instance=mcp-tunnel,app.kubernetes.io/component=gateway
```

Read the names before running anything. A removal command that names `mcp-tunnel-3`, or runs in its directory, acts on the new install. If the wait reaches its 330-second timeout, run `kubectl -n mcp-tunnel get pods` and look for a stuck pod before trying again.

A Helm install would append `&& helm uninstall mcp-tunnel -n mcp-tunnel` to the wait. This install leaves that out: when the pods are gone, delete the resources in its manifests from the cluster. Argo CD omits it too, turning off automated sync before the commands and deleting the install's Application after them.

With every old install stopped, ask an Owner to open the tunnel that has the old domain and select **Archive** in its three-dot menu. Archiving is permanent. This kind of tunnel has no connect or setup tokens, so none need revoking first.

Finish by deleting the old install's Secret, by default `mcp-tunnel` in the `mcp-tunnel` namespace, with a command that doesn't name `mcp-tunnel-3`.